`allowedProviders`, Claude Code's managed list of permitted API providers (v2.1.285 or later), accepts endpoint pins from different `env` blocks depending on where the list is set. A pin is an endpoint variable's value in a managed `env` block. If an administrator source on the machine, meaning an MDM policy or a managed settings file, sets a list, only the `env` blocks of the machine's own administrator sources count. If server-managed settings alone set a list, an `env` value in those server-managed settings counts as well.